**Computer use and browser use toolsets defer as a unit**

`computer_toolset_20260801` and `browser_toolset_20260801`, the Claude API's computer use and browser use toolsets, each defer and expand as a single unit. Two consequences follow when they are used with tool search, the on-demand discovery feature for Claude 4.5 and later models. First, `defer_loading`, which is set per member in the entry's `configs` object, must resolve to the same value on every enabled member. Second, once Claude discovers the toolset through search, every enabled member loads at once.